A customized /review skill in Claude Cowork can be shared with teammates. /review ships with the Commercial Legal plugin and checks contracts such as non-disclosure agreements (NDAs) against a playbook. After you edit it, the skill carries your full playbook checklist, your approved jurisdictions and your escalation triggers. Sharing that version means every requester and paralegal screens NDAs the same way, and counsel sees only the paper that actually needs them.